**Decision guide: gaps in the data during a portfolio rebalance review**

The `portfolio-rebalance-review` skill in Anthropic's Claude for Financial Advisors plugin pulls a household's portfolio data from third-party systems that the advisory firm has connected. Its instructions to Claude differ by the kind of gap.

**A relevant system isn't connected.** Name it, offer in one line to connect it, and carry on with the best pass that the connected systems allow.

**A connected system can't return holdings.** Ask the advisor and stop. Among missing sources, this is the single exception to the rule of carrying on.

**A figure can't be confirmed.** If a connected system doesn't confirm a holding, a tax lot or a cost basis, say that it wasn't confirmed. Supplying an invented number is never allowed.

**A position won't resolve on the analytics platform.** The skill bars stand-in holdings. No portfolio is saved to the platform on positions that the advisor didn't supply. A proxy (a substitute for the unresolved position) is never Claude's own pick. If the advisor tells Claude to choose one, that request does not settle the matter; in the skill's words, "being asked to choose one is not the advisor naming it".

**A figure has nothing to be measured against.** Every drift, risk and concentration figure must carry its governing reference, the standard that it is compared with. That reference is named once, in the form of the review's Data Note, and the same name is reused everywhere. When there is no reference, the figure reads "no stated reference on file".